**Q: I worry about an agent running a huge BigQuery scan by accident. If I set a maximum on billed bytes, the job fails instead of going over, right?**

Right. The field is `maximumBytesBilled`, set in the `configuration.query` object of a BigQuery query job submitted through `jobs.insert`. It is a hard cap: the job fails rather than exceed it. The reference file of the bigquery-api skill, in Anthropic's claude-tag-plugins repository, calls it "A cheap guardrail." The skill's example passes the value as a string:

```json
"maximumBytesBilled": "1000000000"
```